**Briefing: a DPA that arrives only as a link**

*Subject:* how the vendor-agreement-review skill in Anthropic's commercial-legal plugin (anthropics/claude-for-legal on GitHub) handles a data processing agreement (DPA) incorporated by reference.

*The situation.* A main agreement may bring in a DPA with wording such as "available at [URL]" or "as set forth at [URL]". The skill's position is that this document forms part of the contract even though the reviewer does not have it. Claude is told to record the fact explicitly in two places: the Orient table from Step 1 and the review memo.

*Why it matters.* According to the skill, the real data terms live in the DPA. These are subprocessor rights, breach-notification timing, data-return mechanics, standard contractual clauses (SCCs) and audit rights. Until the DPA has been read, any data-protection analysis is partial, and the memo note says so.

*The two remedies.* Claude offers either to send the DPA to `/privacy-legal:dpa-review` for a separate review, which requires that the privacy-legal plugin be installed, or to fetch the document and read it inline before finishing the data-protection analysis in Step 3, the term-by-term comparison. Where privacy-legal is installed, the offer is explicit:

> Want me to hand the DPA URL to `/privacy-legal:dpa-review` once you're ready? That skill is built for the DPA work and will catch subprocessor / SCC / breach-notification issues that this skill only flags at the gate.

*The warning.* Claude must not silently carry on as though a referenced DPA did not exist. The skill states the rule as follows: "A missing DPA and an unread DPA are different gaps — label them differently."